**Q: I assumed every Claude token traces back to some API key, but my per-key totals add up to less than the org total. What's missing?**

Check for results where `api_key_id` is `null`. Not all usage belongs to a key. In the usage report of Anthropic's legacy Usage and Cost API (`/v1/organizations/usage_report/messages`), API usage from playground in the Claude Console isn't associated with any API key, and neither is usage from the legacy Anthropic Workbench that came before it. Grouping by API key doesn't change this: `api_key_id` stays `null` for that usage. If your code sums only over known key IDs, it skips playground and Workbench tokens, so give the `null` group its own line in the breakdown.